To help the model "remember what matters", a crossword-construction tool scores each stored piece of reasoning, discards the low scorers and sorts the rest by relevance. On Claude Sonnet 5.5 the result is failed requests or lost reasoning.

The cause is preserved thinking, the Claude API check that matches every replayed `thinking` block against the conversation recorded in its `signature`. Both habits break it. Taking a block out of the middle leaves a gap, and the block after the gap fails along with every one that follows. Reordering is rejected as well. A failed block means lost reasoning under the `drop_block` setting and a failed request under `error`.

The tool should leave thinking blocks in their original order and give up relevance scoring. If it needs to shed some, it can drop an unbroken run from the oldest end, the newest end or both.